Binder Gauntlet's developability reference, from Anthropic's anthropics/life-sciences repository, measures hydrophobic surface by computing per-atom SASA (solvent-accessible surface area) with freesasa on the binder alone, taken from the complex model with the target deleted. It defines a hydrophobic patch as a connected set of exposed side-chain atoms of A, V, I, L, M, F, W, Y and P (and C if present) within about 5 Å. The reported values are the largest patch area and the total exposed hydrophobic area.